The integration tests for an invoice-sorting tool pass one at a time but fail as a suite. Each test class builds its own Claude client, hands it a static thread pool shared by all the classes, and closes the client at the end. After the first class finishes, the pool accepts no more work.

In the Anthropic Java SDK, `completionExecutor` (available in the latest version) sets the executor that starts async requests, processes responses and runs chained callbacks. If that executor is an `ExecutorService`, closing the client shuts it down. Such an executor should not be shared with other clients or with the rest of the application.

Creating the pool at the point where the client is built keeps it private to that client:

```java
AnthropicClientAsync client = AnthropicOkHttpClientAsync.builder()
    .fromEnv()
    .completionExecutor(Executors.newCachedThreadPool())
    .build();
```

On Java 21 or later, `Executors.newVirtualThreadPerTaskExecutor()` can take its place.